Someone who needs to build a new Nextflow pipeline, migrate an existing one, test it, debug it or run it has a plugin for those tasks in the Claude marketplace. The plugin works with Nextflow Platform, Wave and nf-core. Seqera is its maker, and the marketplace marks it "Anthropic verified". It is listed under the name Nextflow.